**Q: Our test harness chooses the Claude API key at runtime and passes it into my setup function as an argument. Can the TypeScript client use that value without going through environment variables?**

Yes. The `Anthropic` constructor in the Claude API TypeScript SDK takes an `apiKey` option:

```typescript
import Anthropic from "@anthropic-ai/sdk";

function makeClient(key: string) {
  return new Anthropic({ apiKey: key });
}
```

Your harness fits the one situation this option is for: a specific key has to be injected. Written with a literal, the shape is `new Anthropic({ apiKey: "your-api-key" })`. Everywhere else, and for local development in particular, prefer plain `new Anthropic()`, which resolves credentials from `ANTHROPIC_API_KEY`, `ANTHROPIC_AUTH_TOKEN` or an `ant auth login` profile, and don't hardcode a key.